Replies in a smartwatch fitness companion now spill far past the tiny screen. The developer upgraded to Claude Opus 5, saw the longer text, and turned down the setting for how hard the model works. The replies on the watch stayed about as long.

Two facts explain this. The default user-facing responses of Claude Opus 5 run longer than those of prior Opus models. And the setting that was changed, the effort parameter, controls how much the model thinks, not how much it says. Lowering effort can reduce thinking volume without reliably shortening the visible response.

Response length on Claude Opus 5 is controlled by prompting for it explicitly. The developer should add a direct instruction to the prompt, such as "Keep responses focused, brief, and concise," and treat effort as the control for token cost and response time.